# Hidden is not the same as gone: Claude monthly recaps and the data export

The monthly recap is a feature of the Claude apps that summarizes how you have used Claude: the topics you spent time on, your most active day and peak hour, and things you might try. It is offered on Free, Pro, Max, and Ultra plans, not on Team or Enterprise, and it is rolling out gradually. You read it on the Reflect page in Settings, and it appears there only while memory is turned on.

Once generated, a recap is saved, and saved recaps are part of your Claude data export. What the Reflect page displays and what the export contains are two different sets, however, so a recap's absence from the page tells you little until you know why it is absent.

Two kinds of unseen recap are still exported. The first is any recap hidden because memory is off. Turning memory off hides stored recaps without deleting them, and the export still carries them. The second is a recap of earlier months. The Reflect page no longer shows it, but you can find it in the export.

Other unseen recaps are left out. Recaps that you deleted are excluded. A recap is also excluded when a newer recap for the same months has replaced it; the app hides the older version, and the export omits it too. The same exclusion covers a recap hidden because a chat, session, or task that it used was deleted, although in some cases such a recap stays stored for longer and may appear in the export until it is removed.